**Q: I keep hearing about "Cowork." Is it a separate program I have to install, or can I get to it from my phone?**

Cowork is a workspace inside Claude. You'll find it in the Claude Desktop app, and with remote sessions it is also available on the web and on mobile. Before you count on using it from a phone or a browser, check whether remote sessions are available for your plan. If your goal is to have Claude work with files stored on your computer, such as a folder of contract templates, the usual way to begin is to download Claude Desktop and start a Cowork session there.